**Thinking works with what Claude already has**

Thinking, the Claude Platform feature for reasoning before an answer, gives Claude room to work but no new information. A model such as Claude Opus 5.6 still draws on three things while it thinks: the prompt, any tool results, and its training. A fact found in none of those three places is not supplied by thinking, however long Claude reasons about the request.